**`requestId` in `notifications/cancelled`**

`requestId` is the required parameter of the Model Context Protocol (MCP) `notifications/cancelled` notification that gives the ID of the request to cancel. Specification version 2026-07-28 sets a strict rule for it: the value MUST correspond to the ID of a request that the client previously issued. Its type is `RequestId`, and it belongs to `CancelledNotificationParams`. The params below cancel the earlier client request whose ID was `"123"`.

```json
{
  "requestId": "123",
  "reason": "User requested cancellation"
}
```